**PR Steward instructions on a self-hosted runner**

PR Steward sessions in a Claude Code self-hosted environment (public beta, Team and Enterprise plans) load no `CLAUDE.md` or rules file from the runner. The exclusion covers both the runner image and the repository's checkout on the runner. PR Steward instead reads the repository's instruction files from the repository's default branch, so whatever it should follow has to be placed there.